**Why `system_` and `tools` stay fixed in a Ruby tool runner run**

A developer who wants to alter the `system_` or `tools` parameter partway through an automatic tool loop in the Anthropic Ruby SDK meets a limit: by default, neither can change during a run. The beta tool runner (`client.beta.messages.tool_runner`) holds its conversation in a message thread unless told otherwise. The alternative mode resends the entire history on each request, and only in that mode can the two parameters change. The setting that selects it is `thread: false`.